Every morning a developer at a wedding-venue marketplace signs in to Amazon's cloud with single sign-on. She wants those same credentials to cover her terminal work with Claude, including syncing agent definition files from the repo.

The `ant` CLI supports Claude Platform on AWS from version 1.42.0, and `ant apply`, the command that syncs those files, needs a newer version still. She sets two variables:

```sh
export AWS_REGION="your-region"
export ANTHROPIC_AWS_WORKSPACE_ID="your-workspace-id"
```

The flags `--aws-region` and `--aws-workspace-id` do the same job. Every command, `ant apply` included, then goes to the AWS gateway. Requests are SigV4-signed with whatever the AWS default credential chain finds: `AWS_PROFILE`, SSO, environment keys or a role. `ant auth login` doesn't apply there. Other Anthropic credentials such as `ANTHROPIC_API_KEY` outrank these settings, so she unsets them and confirms with `ant auth status` that AWS is active.